**Q: I'm forecasting costs for Claude's advisor tool. Anthropic measured about 4,200 to 5,900 tokens per uncapped advisor call, so can I plug that in as my baseline?**

Avoid that. Those figures come from a hard reasoning benchmark, and such tasks draw substantially longer output from the advisor model than the typical 1,400 to 1,800 tokens of lighter workloads. The numbers are meant for sizing the savings ratio from setting `max_tokens` on the advisor tool definition (type `advisor_20260301`, beta): roughly 7x at 2048 and roughly 10x at 1024, compared with unset. Sample size matters too. With n = 40 for each configuration, accuracy differences across all configurations were within noise. Validate the cap on your own workload before relying on it.